`Prompt is too long` is the message that ends a Claude Desktop turn when the compaction summary request fails on a model ID that the session doesn't recognize. Such a session compacts near 200K tokens by asking the model to summarize the conversation. After that request fails, the session doesn't send the request for Claude's reply to the LLM gateway, even when the provider would accept it.